Output.ai, the workflow development plugin for Claude Code, includes 40+ slash-command skills, meaning skills that are invoked as slash commands. Its Claude marketplace listing names four areas that these skills cover: scaffolding, debugging, evaluation and credential management. The skills are included alongside the plugin's specialist agents and its SessionStart hook.